A secret reference points to an entry, by id, in the secrets file of Claude Code's self-hosted Agent Proxy. When a request that uses one is refused, check these in order:

1. `SELF_HOSTED_AGENT_PROXY_SECRETS_FILE` is set.
2. The id is in the secrets file.
3. Its value is there and not empty.
4. The host is in its `allowed_hosts`.

After changing the secrets file or a setting, restart the proxy. The exception is a new `file:` value, which takes effect without a restart.